The add-a-scope steps give each MCP server scope three pieces of configuration in a Keycloak realm for self-hosted Claude Managed Agents. First comes a realm role that holds no other role and stays out of the default roles and every group. Second is a client scope with the same name as the MCP server's scope, with the role assigned on its **Scope** tab. Third, the client scope is added to the deployment's client as optional. A scope left without a role goes to every agent.